Readers of a research summary may want to know which web results stand behind it. For a Claude API application that answers a request such as "find information about quantum computing breakthroughs in 2025," that means two things are needed: a search of the web, and citations to what the search returned. Claude Platform combines them in a single server tool, one that the API runs on the application's behalf. It is the web search tool, named `web_search` in requests.